**Q: Before I set `SELF_HOSTED_AGENT_PROXY_ACCEPT_INLINE_SECRETS` to `false` on our Claude Code self-hosted Agent Proxy, which requests will start failing?**

With that variable at `false` in its environment, the self-hosted Agent Proxy tells Anthropic, and Anthropic then refuses each request through that proxy that needs any of these four things:

* A secret saved in your organization's settings
* A header value that a rule in a bundle adds
* A token for an OAuth sign-in
* A token made from a saved private key or service account key

The list goes beyond plain saved secrets, so look for bundle header rules and OAuth sign-ins too. Credentials that use a secret reference (`secret:<id>`, naming an entry in the proxy's secrets file) are not affected and still work.